**Operator briefing: timing and retries for Claude Tag Bundle changes**

A Claude Tag Bundle holds instructions and grants, including credentials and Bundle Domains, which are rules that allow or block hosts. Scripts that manage Bundles through the beta Organization API need to account for when changes take effect and how failed requests behave.

*Instructions.* After Update Bundle (`POST /v1/organizations/claude_tag/bundles/{bundle_id}`) changes the instructions, a session that is already running keeps the instructions it started with. The new text applies to sessions that start after the change.

*Credential deletion.* Delete Bundle Credential (`DELETE /v1/organizations/claude_tag/bundles/{bundle_id}/credentials/{credential_id}`) removes the credential and the access to hosts that came with it. Claude Tag stops sending the credential within about a minute. There is no undo, and the secret is not revoked at the service that it belongs to.

*Retrying a new credential.* Create Bundle Credential (`POST /v1/organizations/claude_tag/bundles/{bundle_id}/credentials`) can be repeated after a timeout or a 5xx error. A 409 on the repeat means that the credential was stored. Success does not show that the secret works, because the secret is not tried against the service, and no response returns it.

*Retrying a new domain.* Create Bundle Domain (`POST /v1/organizations/claude_tag/bundles/{bundle_id}/domains`) follows the same pattern: it can be resent after a timeout or a 5xx error, and 409 signals that the Bundle Domain was stored.

*Effects of a new domain.* Allowing a named host permits `GET`, `HEAD` and `OPTIONS` alone by default, and other methods that only the environment allowed are stopped. A block can be overridden by a Bundle that is attached closer to the channel.